Maren tutors high school students in chemistry and pays for Claude Pro to draft practice problems. On weekends she also tinkers with a small grading script in Claude Code, signed in with the same account. She would like to let her chats contribute to making Claude better, but she wonders whether saying yes means her conversations go out with no safeguards at all.

They don't. On the consumer plans, meaning Claude Free, Pro and Max and Claude Code used with those accounts, Anthropic applies several layers of privacy protection once a user allows chats or coding sessions to help improve Claude. Maren's data is separated from her user ID before review, only a small number of model-training personnel can access it, and tools filter or obfuscate sensitive data. Anthropic still recommends being thoughtful about sharing highly sensitive details such as passwords.